A build engineer runs nightly scripts with `claude -p` on Google Cloud's Agent Platform. Months ago he added a speed option to their settings, saw no effect and forgot about it. After updating Claude Code, he wants to know why the jobs cost more.

The likely cause is this entry passed in `--settings`:

```json
"fastMode": true
```

Opus 5.5 ignored it on Google Cloud's Agent Platform. Claude Code 2.1.354 changed it to run Opus 5.6 fast there at double the price, in the `global`, `us` and `eu` regions. No notice appears in `-p`, so his scripts gave no sign of the change. He should check whether he still wants the entry.

The same version changed the `/fast` command in the terminal on Google Cloud's Agent Platform to switch to Opus 5.6 where that model can run fast.